**Sample size sensitivity analyses in the clinical-trial-protocol skill**

Anthropic's clinical-trial-protocol skill has Claude test how robust a protocol's sample size is by recalculating N per arm under three alternative scenarios in protocol Section 9.2. The first lowers the effect size by 20%, the second raises it by 20%, and the third raises the standard deviation by 20%. The template concludes that the proposed sample size is robust to moderate deviations from the assumptions. It adds a warning: "If actual effect size or variance differs substantially from assumptions, study may be underpowered or overpowered."